Marcus works on software for a property management firm. Tenants send photos of repairs, leases arrive as PDF files, staff want answers that point back to the lease text, and the same long instructions go out with every request to Claude on Amazon Bedrock.

One section of the Claude Academy course Claude with Amazon Bedrock groups these subjects: "Features of Claude". It has six lessons, which are Extended thinking, Image support, PDF support, Citations, Prompt caching and Rules of prompt caching. Marcus can turn to Image support for the photos, PDF support for the leases and Citations for answers that refer to the text. For the repeated instructions, the two prompt caching lessons are the ones to study. A quiz on features of Claude ends the section.